`MessageCreateParams` is defined twice in the Anthropic C# SDK for the Claude API: once in `Anthropic.Models.Messages` and once in `Anthropic.Models.Beta.Messages`. The correct one matches the client path being called. Non-beta calls through `client.Messages.*` take the first, and beta calls through `client.Beta.Messages.*` take the second. `Speed` likewise appears in both namespaces. The fully qualified names are:

```csharp
// client.Messages.*      -> Anthropic.Models.Messages.MessageCreateParams
// client.Beta.Messages.* -> Anthropic.Models.Beta.Messages.MessageCreateParams
```